**Headers accepted by List Tunnels**

List Tunnels (`GET /v1/tunnels`) in the Claude API accepts three named headers: `anthropic-version`, `anthropic-beta`, and `anthropic-workspace-id`, an optional string. To use the Tunnels API, `anthropic-beta` must include `mcp-tunnels-2026-06-22`. The Tunnels API is in research preview and may change without a deprecation period. A request might set the first two like this:

```
anthropic-version: 2026-10-21
anthropic-beta: mcp-tunnels-2026-06-22
```